Co-counsel in another city has asked Julian Mercer for a written analysis of a failed equipment-leasing deal by Friday. Julian, a mid-level litigator, has rough notes on the discovery documents, but he needs an actual file that he can send, with headings and references to the underlying record.

Claude produces that kind of deliverable. When Julian provides the discovery documents and asks for a legal memo analyzing them, Claude creates a comprehensive legal analysis document in .docx format. The document is organized into clear sections and carries citations to the source documents, which makes the materials easy to locate for briefing or settlement discussions.

His request should say so directly: "Generate a professional legal memo with clear sections and proper citations to source documents." Julian must still verify the cited document numbers, dates and quotes before he uses any of it in a filing.